**Structured outputs: models, API, and platforms at a glance**

Structured outputs, which make Claude's responses follow a schema, are available on every Claude model through the Messages API. The platforms that offer them are:

- Claude API
- Claude Platform on AWS
- Amazon Bedrock
- Amazon Bedrock (bedrock-runtime)
- Claude Models on Google Cloud (Anthropic managed)
- Claude Models on Google Cloud (Google managed)
- Microsoft Foundry

Managed Agents is the exception, because structured outputs aren't available there.